**The user mistyped a product ID two turns ago**

An agent with thinking on the Claude API has already answered a question when the user notices that the product ID in it was wrong. Rewriting that old message in the history is the wrong fix. The correction belongs in a new user message at the end of the list, with everything earlier left untouched. Each thinking block that Claude produced since then is bound to the content that came before it, a property called preserved thinking.